**We want a cheaper tier than Opus. Do Haiku or Sonnet agents still take mid-session system context?** *A colleague says that's reserved for the biggest models.*

Your colleague has it too narrow. In Claude Managed Agents (beta), mid-session system context is sent as a `system.message` event, and models in several families support it:

- **Haiku:** Claude Haiku 5.5
- **Sonnet:** Claude Sonnet 5.5 and later (Claude Sonnet 5 is excluded)
- **Opus:** Claude Opus 4.8 and later
- **Fable:** Claude Fable 5, 5.1 and 5.2
- **Mythos:** Claude Mythos 5, 5.1 and 5.2

So Claude Haiku 5.5 or Claude Sonnet 5.5 would both work for you, but Claude Sonnet 5 would not. Support is evaluated against the agent's primary model only, so that is the one to compare with this list.